Claude Haiku 5.5 pricing has two tiers, selected by the length of the prompt. Rates are quoted per MTok, meaning per million tokens. For prompts up to 100,000 tokens, input costs $0.10 / MTok and output costs $0.50 / MTok. For prompts over 100,000 tokens, input costs $0.50 / MTok and output costs $2.50 / MTok. The prompt's length thus sets the output rate as well as the input rate.